Over-explaining is the thing to look for when the model has powerful reasoning, which describes Claude Opus. With the fast and economical Claude Haiku, the concern runs the other way, toward whether enough guidance has been given. For Claude Sonnet, the balanced model, the test is whether the instructions are clear and efficient. These three checks are the model-specific testing considerations for an Agent Skill, applied to each model the Skill will run with.